**The claude-quickstarts repo keeps `claude-lock.json` out of git, so I should ignore it in my own project too, yes?**

No, the README of the assistant-ui × Claude Managed Agents quickstart advises the opposite: "In a project of your own, commit it." `claude-lock.json` is the file where `ant apply` records the IDs of the agent and the environment that it creates, and the app reads it. The anthropics/claude-quickstarts repository ignores the file for a reason particular to an example repository, which is that every reader creates their own resources. A developer who builds their own project from the quickstart should follow the README's advice and commit the file.